`stored_ids` is the set of activity `id` values that a SIEM (security information and event management) integration has already saved from the Compliance API Activity Feed. Checking each Security posture activity against it is required, since consecutive look-back runs overlap and return the same activities again. The set can be pruned under one condition: an `id` may be deleted only if it was stored more than 16 days before the latest recorded start of a completed daily re-read, the once-a-day run that covers 15 days.